Hana maintains the website that an architecture studio uses to share project material. The partners want people to browse and open the studio's ONLYOFFICE files inside that site instead of switching to another application.

The skill for this is `apps-embed-sdk`, part of the ONLYOFFICE Developer Tools plugin in the Claude marketplace. It covers embedding ONLYOFFICE Apps, the product formerly called DocSpace, into web apps with the Embed SDK. The package name is:

```
@onlyoffice/docspace-sdk-js
```

It fits Hana's request because the skill is meant for cases where someone wants to embed an ONLYOFFICE Apps file manager, document editor or viewer. The browsing her partners asked for corresponds to the file manager, and opening files corresponds to the editor or viewer. The package name still says "docspace", matching the product's former name.